**Claude Tag tasks that need no connection**

Claude Tag, which lets a team tag `@Claude` in Slack, handles three marketing tasks without any connection to an outside tool: channel recaps, drafts and brand voice rules. All three work on Slack content alone. A connection is a link from the channel to a tool such as Google Drive, HubSpot or Snowflake, and other tasks do depend on one. Answering policy questions from the team's docs uses a knowledge and docs connection, reading leads uses a go-to-market connection, and a metrics digest uses a data warehouse connection.